**Making a new credential vault through the Claude API**

To get a new vault, the Managed Agents beta resource that holds credentials for agents during sessions, send a `POST` request to the path `/v1/vaults` on the Claude API. A successful call answers with status 200 and a `BetaManagedAgentsVault` object that includes the vault's `vlt_...` ID. The API reference name for this operation is Create a Vault.